**Q: First time touching the Compliance API. What's the simplest command to see our Cowork sessions that run in the cloud?**

Those are called remote sessions, meaning Cowork sessions that run in Anthropic-managed cloud environments, and one GET request lists them:

```bash
curl https://api.anthropic.com/v1/compliance/apps/sessions/remote \
    -H 'anthropic-version: 2026-10-21' \
    -H "Authorization: Bearer $ANTHROPIC_COMPLIANCE_API_KEY"
```

Put your Compliance API key in the `ANTHROPIC_COMPLIANCE_API_KEY` environment variable, and the command sends it as a bearer token in the `Authorization` header. With no filters, the list spans every organization the key may read, newest sessions first, up to 100 per page by default. Entries hold metadata only; transcripts come from the messages endpoint.